**What should I audit if extended thinking quietly stops?**

*Code review question. Which patterns in a Claude API integration can disable extended thinking with no error to catch?*

Look for two. The first is a tool loop that rebuilds the assistant turn and leaves out its thinking block, for example by keeping only the tool call before sending results back. The second is a request whose final element is a prefill, meaning assistant text you supply for Claude to continue.

Both leave the assistant turn in progress without a thinking block at its start. The API then handles the request with thinking off, even though `budget_tokens` is set, and the only sign is a response with no thinking block. Returning the assistant turn whole, thinking block first, is the fix.